It is mid-season at a ski resort, and the agent that answers guests' questions about lifts and trails is busy from dawn. The engineer on call wants a security check of its configuration but will not run anything that might alter live settings while guests depend on it.

For an agent on Claude Managed Agents (beta), the `managed-agents-secure` command in Claude Code's Claude API skill suits this caution, because it changes nothing. After updating Claude Code and setting up the `ant` CLI for the agent's workspace, he types:

```text
/claude-api managed-agents-secure
```

The output is a report with two parts. One lists each setting to change, next to its recommended value. The other lists questions that only he can answer. Since the command is read-only, applying any fix remains his job, at a time he chooses.